**Q: We're about to start our first multi-agent build. My plan is to pin down the goal, keep version one as simple as we can, but make it modular from day one. Does that match Anthropic's advice?**

It matches closely. For teams considering a multi-agent implementation, meaning several specialized agents coordinating on one problem, Anthropic's guide to building effective AI agents advises starting by clearly defining what you're trying to accomplish. Next, it says to build the simplest solution that meets your requirements. It also recommends designing for modularity and scalability from the beginning, because that foundation helps later when you need to add new capabilities or scale existing ones.